Kofi is assembling a team of agents for a game studio's build pipeline. His draft lists a helper named "Tester", another named "tester", and a planner that already directs helpers of its own. He asks a colleague whether this will work.

It will not. In the Anthropic Terraform provider's `anthropic_beta_bedrock_agent` resource, a Managed Agents agent on Amazon Bedrock, `multiagent.coordinator.agents` lists the agents a coordinator may spawn, under firm rules. No two entries can name agents with the same name in any letter case, so "Tester" and "tester" clash. A referenced agent must not have `multiagent` set itself, a depth limit of 1, which excludes the planner. Entries must also point to distinct agents once `self` and string forms are resolved, `self` may appear at most once, and each referenced agent must exist and must not be archived. Kofi renames one helper and drops the planner.